How many tokens did a prompt use, how many did the completion use, and what was the sum? A developer who calls Claude through the OpenAI SDK compatibility layer on the Claude API can answer all three questions from the response, using `usage.prompt_tokens`, `usage.completion_tokens` and `usage.total_tokens`. A finer breakdown is not available from the OpenAI detail fields: the layer never fills `usage.completion_tokens_details` or `usage.prompt_tokens_details`, so a chart built on them would have no data.